Building a tool that reviews maintenance logs for a public aquarium, a developer sends the Claude API one unbroken paragraph mixing log entries with requests and wants a cleaner layout to copy.

Example prompts for reducing hallucinations offer a three-part pattern, all placed in the user message. A role can come first, as in "As our M&A advisor" or "As our Data Protection Officer". The material follows as a variable inside tags, like `<policy>{{POLICY}}</policy>` or `<documents>{{DOCUMENTS}}</documents>`. The grounding or verification instructions come after it.

```text
As our aquarium systems engineer, review these maintenance logs.
<documents>
{{DOCUMENTS}}
</documents>

1. Extract exact quotes about pump faults. If you can't find relevant quotes, state "No relevant quotes found."
2. Only base your analysis on the extracted quotes.
```

The application fills `{{DOCUMENTS}}` with the logs before sending. Prompts like this reduce false output without eliminating it, so critical findings still need validation.